`stopDetails()` returns structured information about a refusal in the Claude Java SDK. The response includes it when `response.stopReason()` equals `Optional.of(StopReason.REFUSAL)`. Code reads it with `.ifPresent(...)`, and the two fields inside, `category()` and `explanation()`, are Optionals as well, so each one needs its own presence check.

```java
response.stopDetails().ifPresent(details -> {
    details.category().ifPresent(category -> System.out.println("Category: " + category));
    details.explanation().ifPresent(explanation -> System.out.println("Explanation: " + explanation));
});
```